Part of what "Build an agent that thinks across tool calls" teaches is continuity: the inventory agent in this Anthropic example keeps its reasoning from one turn to the next. On Claude Platform, thinking is the work Claude does before answering, and a response reports it in thinking blocks. Sending those blocks back is required during a tool loop. In other turns it is recommended, because the models that keep earlier blocks use that reasoning.